`run_tests`, a coding agent's custom tool that takes 4 minutes, shows the request sequence of async tools on the Claude Messages API. Request 1 adds the user's task to `messages`, and Claude calls `run_tests`. Request 2 follows right away with a `status: "running"` result, after which Claude says that the tests are running and calls `wait`. Request 3 comes 4 minutes later with the `wait` result and the test outcome, and Claude reports which test failed.